**Q: My `/loop` is already running in Claude Code and I want to reword the instructions in `loop.md`. Do I have to restart it? Also, how long can the file be?**

A restart isn't needed. `loop.md`, the Markdown file that supplies the default prompt for bare `/loop`, can be edited while the loop runs, and your changes take effect on the next iteration. That lets you watch an iteration, adjust the wording and see the result on the following run.

As for length, keep the file concise. Content beyond 25,000 bytes is truncated, so any instructions that fall past that point are cut off. Remember too that edits only matter for a loop that uses the file: Claude Code ignores `loop.md` when you gave a prompt on the command line.